"Features of Claude" is the sixth module of the Claude Academy course "Claude with Google Cloud's Vertex AI", placed right after Retrieval Augmented Generation. Its lessons are Extended thinking, Image support, Citations, Prompt caching, Rules of prompt caching and Prompt caching in action. The module concludes with the Quiz on features of Claude.